**We're setting up a customer-managed key on Azure for a Claude Workspace. A colleague who did this with AWS KMS says we have to put the compartment ID into our key setup. True?**

Not on Azure, and not on GCP either. On those two clouds, Anthropic enforces the binding between your customer-managed encryption key (CMEK) and the Workspace's encryption compartment automatically. You can leave the Workspace's `compartment_id`, which the Claude API returns in the `BetaWorkspace` object from Create Workspace, out of your key configuration.

Your colleague's advice comes from the AWS case. With an AWS KMS key that isn't bound to a user profile, the `compartment_id` goes in the KMS key-policy condition to scope the key to that compartment. For what your Azure or GCP key does require, follow the CMEK integration guide.